Amara, a QA lead, asks Claude to pass a list of failing tests to her session on a lab machine. Claude reports that nothing was sent, and she assumes the network swallowed it.

The cause sits in the target session. Claude Code's cross-session messaging sends text between sessions with the `SendMessage` tool, and `/list-agents` lists the reachable sessions. The lab session's row shows `can't receive cross-session messages (off in that session)`. Either messaging isn't available in that session, or its `crossSessionInbound` setting, which governs incoming messages, is `refuse`.

Claude Code refuses such a message before it leaves the sending machine. The result under the `SendMessage` call begins `Not sent` and names the reason. Once Amara fixes the cause in the lab session, a later listing no longer shows the condition, and Claude can message that session.